**How to run a fair before-and-after latency test on the Claude API**

These steps compare a current Claude API setup with one changed version, using the project's eval, meaning its test tasks with a quality check.

1. **Put both versions in the same run.** Latency shifts with traffic load and time of day, so a number from an earlier session is no baseline. Time the current setup next to the changed one.
2. **Hold the tasks fixed and interleave.** Both versions get identical tasks, and their requests alternate, so that neither version finishes its whole block before the other begins.
3. **Use a realistic client.** Measure from a client that sees what production sees.
4. **Warm the cache.** The comparison is made with the prompt cache warm.
5. **Run the current setup twice.** Nothing differs between those two eval runs, so the gap between them is the noise of the measurement.
6. **Read the difference against the noise.** When the changed version differs by less than that gap, the finding is "can't tell". That verdict says the test could not resolve an effect. It does not say the change did nothing.
7. **State the sample.** Report the before and after figures with the number of tasks and the number of runs behind them. If there was only one run, say that the result is indicative.

A budget may be too small for step 5 on every task. In that case, repeat the runs on a slice of the eval, and report only which way the wait moved, because a slice supports a direction and not a figure.